**Default value and SDK spellings of `served_version_pinned`**

`served_version_pinned` starts out as `false` on a plugin in the Claude Enterprise Plugins API. In that state the served version, meaning the one members receive, normally follows the plugin's newest version. The field's spelling depends on the SDK language: Java and PHP use `servedVersionPinned`, and C# and Go use `ServedVersionPinned`. "Normally" matters here, since with content scanning on, some new versions wait for their scan before being served.